**A timeline of session moments changed in Claude Code 2.1.304**

This timeline places four Claude Code 2.1.304 changes at the point in a session where each appears. Each has its own conditions, so one session will not necessarily meet them all.

**Before work begins: resuming.** On Pro and Max plans, a warning appears when resuming an inactive conversation would take a noticeable share of the 5-hour usage limit. One option is to resume anyway. The other is to open a new conversation, where Claude can look up the earlier one when the user refers to it.

**The first turn: cloud sessions.** Plugins synced from claude.ai can bring local MCP servers that communicate over stdio. The first turn of a new cloud conversation used to wait for these servers and now does not. A server that sets the following is still waited for:

```
alwaysLoad: true
```

**As requests go out: custom gateways.** When `ANTHROPIC_BASE_URL` is set to a custom address, tool search is now enabled by default. Should the gateway return a 400 or a 422, Claude Code tries the request again with tool search left out.

**Mid-session: the `/fast` dialog.** A user on Opus 5.5 who runs `/fast` sees a title without the "(research preview)" label, which the release removed.